**Comparing `reason` across two scans of the same files**

The `reason` of an `errored` content scan in the Plugins API says why the scan errored, and comparing it across scans tells you when to stop. If the same plugin files get a new scan and it ends `errored` with an unchanged `reason`, do not upload those files another time. Two scans that both give `scan_did_not_finish` are an example. Contact support at that point.